With a sale starting tomorrow, Mei-Lin, a quality tester at a shoe retailer, has time to check only the landing page of the StoreConnect shop. She wants problems listed in order of importance and confirmed as real.

For this she can run a command from the StoreConnect Agent Skills plugin for Claude:

```
/sc-theme-review
```

The command audits one theme path, template or page URL and returns ranked, verified findings. Mei-Lin has the landing page's address, so the page URL is the target that fits, while a developer might choose a template or theme path. Ranking tells her what to look at first. If she wants to know which checks exist or how severity is judged, the command's description points to the `storeconnect-theme-review` skill, which it says to load for the check catalog and severity rubric.